**Walkthrough: a Python function that totals one workflow run's tokens**

With dynamic workflows in Claude Managed Agents (beta), a workflow run executes an agent-written program whose agents work in session threads. The run carries no price of its own. Its agents' tokens are billed like the session's other tokens, at each model's rates, so the run's usage comes from its threads.

In this Python sketch, `fetch_threads` and `token_count` are your own helpers. The first lists the session's threads and returns one page of them as dictionaries, plus the response's `next_page`. The second adds up the token counts in a `usage` value.

```python
def run_tokens(run_id, fetch_threads, token_count):
    total, page = 0, None
    while True:
        threads, next_page = fetch_threads(page=page)
        for thread in threads:
            if thread.get("workflow_run_id") != run_id:
                continue
            if not thread.get("usage"):
                continue
            total += token_count(thread["usage"])
        if next_page is None:  # null or missing
            return total
        page = next_page
```

The two `continue` lines drop threads from outside the run and threads with no `usage`. Status is deliberately not filtered. Archived threads stay in the list as `terminated`, which lets the function total a run that has finished.

The loop has no cap on thread count either. A workflow can start at most 1,000 agents in a run, but the server can run a failed agent again on a new thread, so more than 1,000 threads might match.

Swapping in each thread's `list_cost` changes what the result means: that sum leaves out session runtime and is built from separately rounded figures.